The Code Modernization Playbook, published by Anthropic, describes two legacy constraints in healthcare and pharma. First, statistical computing systems running SAS or proprietary languages often lack the flexibility to incorporate modern AI/ML capabilities, which could potentially accelerate drug candidate identification or improve trial outcome predictions. Second, researchers frequently meet outdated technical limitations, such as batch processing requirements for genomic data that contemporary systems can handle in real time.